**Q: Minimum body for `POST /v1/organizations/federation_rules`?**

The Claude API's beta Create Federation Rule endpoint requires five fields: `issuer_id`, `match`, `name`, `oauth_scope` and `target`. The optional ones are `applies_to_all_workspaces`, `attributes`, `description` (at most 2000 characters), `token_lifetime_seconds` and `workspace_id`. One catch: `workspace_id` is required unless `applies_to_all_workspaces` is true, so a working body includes one of those two. Leave `attributes` empty, since any non-empty value is rejected.

```json
{
  "issuer_id": "fdis_01SDCCSbTxrXDpWc1phhtcfK",
  "match": {
    "claims": {
      "event_name": "push",
      "ref": "refs/heads/main",
      "repository_id": "123456789",
      "repository_owner_id": "987654321"
    }
  },
  "name": "prod-deploy-pipeline",
  "oauth_scope": "workspace:developer",
  "target": {
    "service_account_id": "svac_01SDCCSbTxrXDpWc1phhtcfK",
    "type": "service_account"
  },
  "workspace_id": "wrkspc_01AbCdEfGhJkLmNpQrStUvWx"
}
```